**Searching my Go project for `BedrockAgentCreateParams` turns up nothing. What's the params type called for creating a Claude Managed Agents agent on Amazon Bedrock?**

The Go SDK names it `anthropic.BetaBedrockAgentNewParams`. `BedrockAgentCreateParams` is the name that other SDKs use for the same purpose. The fully qualified forms in C# and Java are these:

- C#: `Anthropic.Models.Beta.Bedrock.Agents.BedrockAgentCreateParams`
- Java: `com.anthropic.models.beta.bedrock.agents.BedrockAgentCreateParams`

In the Claude Managed Agents beta on Amazon Bedrock, the agents, sessions and memory stores resources come with parameter types of their own, and the create-agent type is one example. Each type shows the fields of its request, so opening the type's definition tells you what you can send.